# Decision guide: cloud client options in the Anthropic Go SDK

Two December 2026 releases of the Anthropic Go SDK, 2.23.0 (2026-12-16) and 2.25.0 (2026-12-18), changed what a Go program can do with the `aws`, `bedrock` and `vertex` packages. Match the need to the feature.

| Need | Use | Added in |
|---|---|---|
| A smaller binary for a Vertex program | `vertex.NewClient` | 2.25.0 |
| Signing with AWS credentials already in hand | `AWSCredentials` on `aws.ClientConfig` | 2.23.0 |
| Counting tokens on Amazon Bedrock | `Messages.CountTokens` or `Beta.Messages.CountTokens` | 2.23.0 |

**When binary size matters.** Upgrading is the first step: 2.23.0 cut the SDK's binary size overhead by 59% in basic programs. Vertex users got a further option two days later in `vertex.NewClient`, which was added for smaller binaries.

**When the program has loaded its own AWS credentials.** Set `AWSCredentials` in `aws.ClientConfig`, and requests are signed with those credentials. The 2.23.0 release also added caller types for an IAM user and for a root user on Amazon Bedrock.

**When a Bedrock program needs a token count.** Build the client with `bedrock.WithConfig` or `bedrock.WithLoadDefaultConfig`. The counting methods call Bedrock's own CountTokens API, for which AWS asks for the IAM permissions `bedrock:CountTokens` and `bedrock:InvokeModel`. These requests omit the user profile ID. Coverage was partial at release: Bedrock counted only some models, by foundation model ID.